Rule 2 of the datapack-builder skill, which sits in Anthropic's Investment Banking plugin and builds Excel data packs, deals with operational data, defined as data that counts things. Its triggers are Units, Stores, Locations, Employees, Customers, Square Feet, Properties and Headcount. These values take a number format with commas and no $ sign:

```
#,##0
```

For negatives, the rule calls for parentheses, as in (123), consistent with the rest of the table.